# What to measure before relying on `"drop_block"`

`"drop_block"` ends the Claude API's "bound to a different conversation" errors by discarding invalid thinking blocks, and it isn't free. The prompt cache is invalidated starting at the first dropped block. A preserved-thinking model such as `claude-opus-5-6` can spend additional output tokens reworking reasoning that it can't read anymore. Output quality and latency can shift as well. Run evals on your own workload before depending on this value of `thinking.block_binding.prefix_mismatch_behavior`, which is sent with the beta header `thinking-binding-controls-2026-08-01`.